# Latency tuning has no role in asynchronous Claude jobs

Synchronous latency concerns a caller waiting on a direct response from Claude, and batch processing is asynchronous. Fast mode tunes exactly that latency, so its `speed` parameter does not belong in a batched request and fails validation. Server-side fallback is in a similar position: it doesn't apply to batches, and sending its `fallbacks` parameter also yields a validation error. Both rules come from the Message Batches API on Claude Platform.